Ten questions into tracing a family line, a user of a genealogy assistant switches a setting so that dates appear day first. The app now staples that preference to each question she types, which clutters the request-building code.

Claude Managed Agents has an event that needs sending only once. A `system.message` carries privileged system-level context, and its reach is the turn it accompanies plus every turn that follows in the session. The app sends "Write dates as day, month, year" when the setting changes and leaves her later messages untouched.

The same persistence means that the event is meant for context that should shape behavior going forward, because it does not expire after one reply. It works only when the agent's primary model supports it, for example Claude Sonnet 5.5 or later. On Claude Sonnet 5 the event fails with `model_does_not_support_mid_conversation_system`.